Five tool names available for advertising data in Claude contain the string `ads_query`. Four begin with `get_`, namely `get_ads_query_list`, `get_ads_query_materials`, `get_ads_query_platforms` and `get_ads_query_schema`, and one begins with `execute_`, namely `execute_ads_query`. They belong to the Helium 10 plugin in the Claude marketplace, which does not support Helium 10 accounts below the Diamond tier.